# Worked example: from a Slack emoji to a merge request at Zapier

Zapier's engineering teams adopted Claude Code rapidly, using it for tasks from code generation to automated merge requests, according to Anthropic's Claude Enterprise case study on the company. A merge request is a proposed code change submitted for review. One system, built by Zapier's CTO, shows how such automation runs from start to finish.

1. **Trigger.** Someone adds an emoji to a Slack thread.
2. **Analysis.** Claude analyzes the context.
3. **Generation.** Claude generates code.
4. **Handoff.** Claude creates a merge request for the team to review.

The whole sequence takes place within minutes. A person starts it with the emoji, and people review the result, while Claude carries out the three steps in between.

The case study describes a wider pattern of this kind at Zapier. Reid Robinson, Lead Product Manager of AI, said the company's approach was to ask, "What would you do if you could run Claude in your sleep?" That way of thinking led Zapier to build agent-based workflows in which Claude works autonomously across multiple systems, handling jobs from content generation to customer research.

Speed also showed up in everyday habits. The case study reports that Zapier's shift to an AI-first culture let teams move faster, and its example is scheduling: teams proposed meeting later the same day instead of putting a follow-up off until next week. Wade Foster, Zapier's CEO, described the effect this way: "Those little gains compound. They build speed, energy, and trust."